A platform engineer named Tomás wants his Claude Agent SDK agent to notify an internal web service at key points in its run. He assumes that anything configured in a settings file must be a shell script, so he has been wrapping his web requests in Bash.

Filesystem hooks, which are defined in `settings.json` and loaded when `settingSources` includes the relevant source, support five types:

- `"command"` runs a shell script.
- `"http"` sends a POST to an endpoint.
- `"mcp_tool"` calls a tool on a connected MCP server.
- `"prompt"` has an LLM evaluate a prompt.
- `"agent"` spawns a verifier agent.

For Tomás, the `"http"` type posts to his service without the wrapper script. With `settingSources: ["project"]` in TypeScript, or `setting_sources=["project"]` in Python, the SDK loads the hooks from `.claude/settings.json`.